**Q: I left `$schema` off a JSON Schema in my MCP server. Does it get read as draft-07?**

No, it is read as JSON Schema 2020-12. The Model Context Protocol (MCP) specification 2026-07-28 uses JSON Schema for validation throughout the protocol, and a schema with no `$schema` field defaults to the 2020-12 dialect (a dialect is a version of JSON Schema). This schema is 2020-12:

```json
{
  "type": "object",
  "properties": {
    "name": { "type": "string" },
    "age": { "type": "integer", "minimum": 0 }
  },
  "required": ["name"]
}
```

Implementors are RECOMMENDED to use 2020-12. Implementations MUST support at least that dialect and SHOULD document which additional dialects they support.